The sample size fallback in Step 4 of the clinical-trial-protocol skill, in Anthropic's healthcare plugin (anthropics/healthcare), applies when the calculation fails. Claude is told to show this warning and continue with an enrollment target taken from similar trials found in Phase 1 of the workflow:

```
Warning: Sample size calculation could not be performed.
Error: [error message]

Falling back to pattern-based approach using similar trials from Phase 1.
⚠️  IMPORTANT: Sample size requires biostatistician review and validation.

Proceeding with protocol generation using enrollment target from similar trials.
```